Knowing the cloud provider is not enough to tell who operates a Claude platform, since AWS and Google Cloud each host one of both kinds. On AWS, Anthropic operates Claude Platform on AWS, while Amazon Bedrock is partner-operated. On Google Cloud, the offering that Anthropic operates is Claude Models on Google Cloud (Anthropic managed), and the partner-operated one is Claude Models on Google Cloud (Google managed). On Microsoft Azure, Claude is offered through the Anthropic-operated Microsoft Foundry.